The agent ID and the environment ID carry a Claude Managed Agents (beta) agent from the Claude Console into code. Once the agent works as expected, copy both IDs from Console, then reference them when creating sessions. In the Python SDK that looks like this:

```python
session = client.beta.sessions.create(
    agent="agent_01J8XkN5uT3vHpLqRfWdY2",
    environment_id="env_01K2mPsT7hNwR4jXuLvCqD8",
    title="My first session",
)
```